An environment that defines `ANTHROPIC_GOOGLE_CLOUD_PROJECT` and `ANTHROPIC_GOOGLE_CLOUD_WORKSPACE_ID` is prepared for the Anthropic managed offering of Claude Models on Google Cloud, not for the Google managed one. In the Anthropic Java SDK, those two variables are read along with Google Application Default Credentials by the `fromEnv()` method of a beta backend, `GoogleCloudBackend`. Its artifact is installed next to the base dependency:

```kotlin
implementation("com.anthropic:anthropic-java:3.27.0")
implementation("com.anthropic:anthropic-java-google-cloud:3.27.0")
```